Plugins and instructions can outlast the attachment that supplied them. An admin who removes a Bundle (a named set of access for Claude) from a busy Slack channel should expect that sessions in progress might continue to hold both. Those sessions do hear about the removal, since Claude Tag informs them that their access changed. The operation behind this behavior is the deletion of a Bundle target in the Claude Tag API, which is in beta and open only to Claude Enterprise organizations.